**Start 2, end 4: which blocks is that?**

*Five text blocks in my `search_result`, Claude Messages API.*

It covers the third and fourth. In a `search_result_location` citation, `start_block_index` and `end_block_index` behave like a Python slice over the cited result's `content` array. Counting begins at 0, the start block is included, and the end block is left out. With five blocks numbered 0 through 4, the pair 2 and 4 selects blocks 2 and 3.

```python
blocks = result["content"][citation["start_block_index"]:citation["end_block_index"]]
```

The text of those blocks, joined together, is what the citation's `cited_text` contains. Subtracting the start from the end gives the number of blocks cited.